# Administrator briefing: Claude Code 2.1.273

Four items in the Claude Code 2.1.273 release affect people who manage settings, access or monitoring for an organization.

**A setting changed location.** For Claude Code on the web, the admin setting named "Share cloud sessions" had lived on the Claude Code page. The release placed it under Data and privacy. As a result of the move, Data and privacy admins can also manage it.

**Sign-in asks for one more thing.** Signing in to Claude Code with a Claude account was changed to also request access to the user's claude.ai plugins.

**Claude Tag follows more channels unprompted.** Claude Tag is the product in which Claude works in Slack. Before this release, Claude started watching a related public channel only when someone asked. After it, Claude begins watching related public channels on its own. Anthropic's example was an incident channel that a conversation depends on.

**Telemetry can be more specific.** Claude Code emits OpenTelemetry data, including cost and token metrics. Version 2.1.273 changed what this setting does:

```bash
OTEL_LOG_TOOL_DETAILS=1
```

When it is set, those cost and token metrics also carry real agent, skill, plugin and MCP server names.

**Summary for handover**

- Look for "Share cloud sessions" under Data and privacy.
- Expect a claude.ai plugins access request at Claude account sign-in.
- Expect Claude Tag to watch related public channels without a request.
- Expect real names on cost and token metrics where `OTEL_LOG_TOOL_DETAILS=1` is set.